**PostHog plugin for Claude Code: are there shortcut commands for flags, queries, A/B tests and errors?**

There are. The PostHog plugin for Claude Code includes 12 slash commands, and four of them match those jobs. `/posthog:flags` handles feature flag management, `/posthog:insights` is for analytics queries, `/posthog:experiments` covers A/B testing, and `/posthog:errors` is meant for debugging.

```
/posthog:flags
/posthog:insights
/posthog:experiments
/posthog:errors
```

Each name begins with the same `/posthog:` prefix, followed by the area of PostHog it addresses. The commands sit alongside plain-language prompts, which the plugin also accepts.